A statistician wants repeatable benchmark runs. Her plan is to fix a random seed for each repetition and to ask for the first 20 tasks by count.

The eval-audit-and-sweep skill's tau2-bench reference, from the Picking the Right Model workshop in anthropics/cwc-workshops, advises against both. On the seed, it says that tau2's `--seed` is forwarded to the LLM call but Anthropic ignores it, so the flag should not be passed. A "trial" in the sweep is just an independent rerun. On task selection, `--num-tasks N` takes `tasks[:N]`, the first N tasks in the list. The reference prefers `--task-ids ...` because the set is then explicit. For the workshop's 20-task airline subset, she would pass these IDs:

```
0 1 2 6 8 9 10 11 14 15 16 17 18 19 20 22 31 33 41 42
```